**Steering interleaved thinking**

In the Claude API, interleaved thinking refers to reasoning that takes place between tool calls, as opposed to reasoning before a response. Prompts can direct both kinds. Reflection after tool use is one of the places where thinking helps most, so a prompt can request exactly that:

```text
After receiving tool results, carefully reflect on their quality and determine optimal
next steps before proceeding. Use your thinking to plan and iterate based on this new
information, and then take the best next action.
```